**So I left a Claude Code session running on my desktop and now I'm on the couch with my phone. Any way to steer it from here next time?**

Set up Remote Control, which lets you drive a running Claude Code session from your phone or browser. On your machine, run this command:

```
claude remote-control
```

The `/remote-control` command is the other way to turn it on. You can then start or drive the session from claude.ai/code or from the Claude mobile app. Claude itself still runs on your own machine, in the CLI, Desktop, or VS Code, and that is the difference from a cloud session. Remote Control is best for steering work in progress from another device.